**Is there an actual API feature for making Claude's output follow a schema, or is it all prompt tricks?**

There is one, called structured outputs, and it was designed specifically to make Claude's responses follow a schema that you supply. It covers several jobs that developers used to handle with prefill, the practice of writing the start of the assistant's reply for Claude to continue. You can use it where a prefill once forced a format such as JSON or YAML, where you need classification into known labels, and where you want to keep introductory text out of the answer. This matters on Claude 4.6 and later models and Claude Mythos Preview, where a prefilled last assistant turn returns a 400 error. Asking for the structure in plain words is also worth trying first.